The group structure in Claude Enterprise, meaning the organization's named sets of members and the roles attached to them, is built once and covers every surface in the contract. A surface is a Claude product such as Cowork or Claude Code. A role, the set of permissions attached to a group, applies across each of those surfaces, so what it grants in one product doesn't need to be recreated for the next.